**I'm writing a test that asserts our Compliance API Security posture numbers equal the Security posture page's, overall and per product. Reasonable?**

Such a test can fail with nothing wrong in your code. Each API request evaluates every control again, and so does each load of the page. A setting can change between the two, or it can fail to be read for one and not the other, and the figures then disagree.

The per-product assertion can't be built at all. The page groups controls by product, and those groups cannot be rebuilt from the response. Its only grouping field is `section`, and the page does not make its groups from sections alone. Counting by `section` works, but it gives different rows from the page's.